No extra outbound connection from a self-hosted Claude Managed Agents server is needed for agents to search the web or fetch pages, since the service that answers model calls (the inference provider) runs those operations where it offers them. An operator has to opt in first through the server's settings, because both tools are off by default. The tools in question are web search and web fetch.